A member may have added a plugin straight to a Slack channel, or it may be attached to a workspace or to all of Slack. A script that lists and reads Claude Tag Bundles can overlook those attachments, and it can also hit Bundles that the API won't let it change. Either way, fully removing the plugin from Claude in Slack calls for a visit to claude.ai alongside the Claude Tag API, a beta for Claude Enterprise organizations only.